`Read` is one of the built-in tools in Claude Code. Claude gives it a file path, and the tool returns that file's contents with line numbers. Text is not the only input it handles: Read also opens images, PDFs, and Jupyter notebooks. Size limits apply to each kind of file, and Read refuses files whose extension it treats as binary, such as `.zip`.